When top accuracy matters more than token count on a multistep task that Claude Sonnet 5.5 answers through structured outputs, such as totaling a document's figures into schema-matching JSON, raise the effort level. No think-first instruction is needed in the system prompt to get the highest accuracy this way, but expect more output tokens than `high` consumes. The configuration is adaptive thinking with effort set to `xhigh`.